A math homework helper raises or lowers how hard Claude reasons depending on each question. Midway through long sessions, the developer notices that the earlier conversation stops being reused whenever that setting shifts.

This follows from how prompt caching, the Claude API's reuse of processed prompt prefixes, interacts with thinking. The thinking configuration is rendered into the prompt itself. Switching thinking modes, or changing the budget in extended mode, therefore invalidates cached message prefixes. Cached system prompts and tools can be invalidated too. A change to the `output_config.effort` value can have the same result.

To avoid these invalidations, the helper picks its thinking mode, any budget and its effort value when a session begins and holds them steady. The `cache_read_input_tokens` field in each response shows whether the history is being read from the cache.